Not all data from a Claude deployment in Microsoft Foundry stays on Azure, even with the "Hosted on Azure" hosting option. Usage and billing data, identifiers, and safety classifier scores are examples of what Anthropic keeps on its own systems outside Azure. These items fall under operational data, and the storage outside Azure applies to operational data that holds no prompts and no completions.